Three lawyers are splitting a lease portfolio review, and Priyanka, who leads them, cannot tell which spreadsheet entries a person has compared against the leases and which are still untouched extractions.

The Excel output of the `tabular-review` skill, from the corporate-legal plugin in Anthropic's claude-for-legal repository, has a safeguard for this: the `Verified` column, which makes the table's verification state auditable. Each data column gets its own `Verified` column, blank by default, and the reviewer marks it. The deal team can then see at a glance what a human has actually checked.

Priyanka's reviewers can hover over a cell to read the quote in its comment, open the lease at the cited location, and mark `Verified`. A blank means no reviewer has yet marked that value as checked.